An in-house investigator named Tomás has a meeting in an hour and needs to know what his case documents say about one disputed issue. His company keeps those documents in Everlaw, and his team already runs part of its work through Claude. He asks a colleague whether the two can be used together.

Everlaw's listing in the Claude marketplace addresses this. According to the listing, connecting Everlaw to Claude combines Everlaw's AI and analytics with Claude-based workflows. It invites users to "search, analyze, and pull case insights in seconds—right from your documents." The speed is the listing's claim, and it is the reason the integration fits a deadline like the one Tomás faces. The way to start is the "Add to Claude" link on the Everlaw marketplace page at claude.com.